# The Token Count Beside the Claude Code Spinner

While Claude works in the main conversation, Claude Code shows a spinner, and the line next to it can end with an elapsed time and a token count:

```text
Deciphering… (10m 27s · ↓ 5.5k tokens)
```

The number is a live and approximate tally of the output that the current turn has produced so far. Its arrow points down while output arrives or while tools run.

**What goes into the count.** The count covers what the turn generates. That includes the text Claude streams back, the tool calls it makes, its thinking, and the output of any subagents that run in the foreground. Material that Claude Code sends to the model is left out, so the prompt, the conversation history and the rest of the context don't move it.

**When it starts over.** The count resets at the start of every turn. It also resets when Claude Code compacts the conversation.

**When it is absent.** No count appears until output starts arriving. It also stays hidden when the row is too narrow to hold it, and in screen reader mode.

**How it relates to other token figures.** Two other numbers in Claude Code measure different things and won't match it. The `Usage by model` output figures in the Session block of the `/usage` command add up the whole session, whereas the spinner covers one turn. The token count that verbose mode adds measures the size of your context, not the output of a turn.